One `except` clause can catch every error type that the Python Agent SDK defines, whether the cause is a failed connection to Claude Code, a missing CLI, or a failed process. This works because all SDK errors share a single base class, itself a subclass of `Exception`. That class is `ClaudeSDKError`.

```python
try:
    async for message in query(prompt="Create a Python web server"):
        print(message)
except ClaudeSDKError as error:
    print(error)
```